An honest report on designed protein binders states what was not checked and which candidates were set aside, each with the reason. Those two subjects close a list of nine, as numbers 9 and 8. Ahead of them come (1) binding evidence beyond the objective plus controls and consensus call, (2) function/blocker, (3) specificity and species cross-reactivity, (4) robustness, (5) native context, (6) developability per design and (7) uncalibrated interface metrics. This list defines the markdown validation dossier that the binder-gauntlet skill in the anthropics/life-sciences repository has Claude write.